**How the eight Anthropic SDK languages split on middleware syntax**

Two questions sort the Anthropic SDKs into groups when it comes to middleware. Middleware, also called an interceptor, is the hook that intercepts and modifies the SDK's requests and responses, running your code before the HTTP client sends a request and again after the HTTP client receives the response.

**Question one: how are several middleware given to a new client?**

Five SDKs take a list:

- Python: `middleware=[first, second]`
- TypeScript and Ruby: `middleware: [first, second]`
- PHP: `'middleware' => [$first, $second]`
- C#: `Handlers = [first, second]`

Two SDKs chain one call for each middleware. Java writes `.addInterceptor(first).addInterceptor(second)`, and Rust writes `.middleware(first).middleware(second)`. Go stands alone, passing the middleware as arguments of a single option: `option.WithMiddleware(first, second)`.

**Question two: what does the forwarding call take?**

Inside a middleware, one call passes the request to the next handler. Six SDKs give that call the request and nothing else:

| SDK | Forwarding call |
|---|---|
| Python | `call_next(request)` |
| TypeScript | `next(request)` |
| Go | `next(req)` |
| PHP | `$next($request)` |
| Ruby | `call_next.call(request)` |
| Rust | `next.run(request)` |

C# and Java add a second argument: `next(request, cancellationToken)` in C#, and `nextClient.execute(request, requestOptions)` in Java.

The two groupings do not line up. Java and Rust share a registration style but differ in the forwarding call. Java and C# share the two-argument forwarding call but register differently, Java by chaining and C# by a list. The naming varies as well: Java's registration method uses the word "interceptor" and C# uses `Handlers`, while the remaining six SDKs say "middleware".